When an instrument is missing from the list of native allotropy parsers, conversion to the Allotrope format ASM depends on what the data holds. If it contains recognizable measurement fields (sample IDs, values, units, timestamps and the like) and those fields map to an ASM technique schema, it remains convertible. That condition is stated in the supported-instruments reference of instrument-data-to-allotrope, a skill from the Bio-Research plugin in Anthropic's knowledge-work-plugins repository.